A batch action in Claude's browser use tool (`browser_toolset_20260801`, declared in a Messages API request) is one assistant turn that holds several member `tool_use` blocks, such as `left_click`, then `type`, then `key`. Members are the individual tools in the toolset. The response has the same shape as parallel tool use, but your application runs the blocks sequentially, in the order given, instead of concurrently. It then sends a single `user` message with one `tool_result` per `tool_use`, and every result echoes `toolset_name`. This is one result from such a message:

```json
{
  "type": "tool_result",
  "tool_use_id": "toolu_01D7FLrfh4GYq7yT1ULFeyMV",
  "toolset_name": "browser",
  "content": "Clicked element ref_3."
}
```